**A folder name with a square bracket in it**

An archivist, Lucia, uses Claude Code to write caption files for a photo collection. One folder is named `photos [2024`, a leftover from an old import. Her captioning rule works for the other folders she listed but never for that one.

The cause is glob syntax in the rule's `paths` field, the frontmatter list that limits a `.claude/rules/` file to matching files. An opening `[` begins a bracket expression such as `[abc]`. When it can't be read as one, as in `photos [2024/**`, the pattern is invalid and matches nothing. Claude Code keeps the rule's remaining patterns working, which explains why only one folder was affected.

Lucia matches the literal bracket by escaping it with a backslash and wrapping the pattern in single quotes:

```markdown
---
paths:
  - 'photos \[2024/**'
---
```